**Briefing: Juno's user base and direction**

Juno is an AI health assistant for people living with chronic illness. Users talk to it by voice or text about how they feel each day, and it turns those conversations into symptom patterns and doctor-ready summaries. Its voice and text agents run on Claude. This briefing draws on Anthropic's customer case study of the company.

**Size.** After launching in October, Juno grew to more than 100,000 users. A two-person team built the app and maintains it with Claude Code, Anthropic's agentic coding tool.

**Who the users are.** Half of the people on Juno manage more than three conditions at once. Co-founder and CEO Marshall Gould disputes the view that chronic illness is a niche, saying that "one in three adults live with a chronic condition."

**How the roadmap is set.** The founders, who both live with chronic conditions, run five to ten user calls a day and use them to shape what comes next.

**Where the company is aiming.** Beyond daily symptom tracking, Juno's larger goal is diagnosis. Gould puts the reasoning this way: "The one thing every person with a chronic illness has in common is that they were once undiagnosed."